**Choosing between environment credentials and an explicit key in Ruby**

Most Ruby programs that call Claude Managed Agents let the SDK find credentials in the environment, and that default is preferred for local development. The deciding question is whether the program must use one particular key that it supplies itself. If the answer is no, the constructor stays empty. If the answer is yes, the key goes in through the `api_key:` keyword argument of `Anthropic::Client.new`.

```ruby
# Default: credentials come from the environment
client = Anthropic::Client.new

# A specific key has to be injected
client = Anthropic::Client.new(api_key: "your-api-key")
```